**Q:** Hi! I'm building a meeting bot on Zoom RTMS and I'd love a separate audio track for each person instead of one blended track. Is there a setting for that, and something similar for video?

**A:** There is, and it's the `MEDIA_DATA_OPTION` enum. For per-participant audio, use 2, `AUDIO_MULTI_STREAMS`. The blended track is 1, `AUDIO_MIXED_STREAM`, which combines all audio.

Video works differently, because both of its options are single streams. Value 3, `VIDEO_SINGLE_ACTIVE_STREAM`, delivers the active speaker's video. Value 4, `VIDEO_SINGLE_INDIVIDUAL_STREAM`, delivers the video stream of one manually selected participant. Value 0 is `UNDEFINED`. These definitions come from the RTMS data types reference in the `rtms` skill of the Zoom plugin, in the anthropics/knowledge-work-plugins repository.